The script finally works. A veterinary clinic's intake assistant, built on Claude, now has a command that feeds it a fixed set of pet-owner messages and prints a score, and the developer wants to start rewriting prompts tonight.

The `/claude-api hillclimb` workflow on Claude Platform suits this goal: run the eval, read the failures, change something, and run again until the score stops moving or the budget runs out. It treats a runnable eval as not yet trustworthy, though, so must-pass harness checks come before round 1. They include proving that the eval can detect a win, probing the wiring, recomputing the headline number, spot-checking the grading, and verifying the served model and retry behavior. Climbing on a broken measurement is worse than not climbing, because the developer would "improve" an artifact, declare victory and ship nothing.